**FAQ: "That spend isn't where I expected it" in the cost report**

These answers concern Get Cost By Dimension (`GET /v1/organizations/analytics/cost`), a beta Claude API endpoint that splits cost by the dimensions listed in `group_by[]`. Requests need `anthropic-beta: analytics-usage-cost-2026-08-24` and a `read:analytics` or Admin API key. Organizations with HIPAA readiness enabled cannot use it.

*Why does a member's activity show under neither `chat` nor `cowork`?*
If the member has Chat and Cowork unified turned on (Cowork's features inside claude.ai chat), both kinds of usage are reported with the product value `chat_cowork_unified`.

*Can every organization filter on `chat_cowork_unified`?*
No. It is accepted as a filter only where Chat and Cowork unified is available.

*Does the `science` row include everything done with Claude Science?*
Not necessarily. `science` is Claude Science, but using the Claude Science plugin in chat and Cowork can be reported as `chat`, `cowork` or `chat_cowork_unified`.

*Is `claude_meetings` the full cost of Claude Meetings?*
It covers work that Claude Meetings runs for the organization, not for a user account, and only part of that. Some is reported as `claude_code`, including work dating from before the organization's reports began showing `claude_meetings`.

*Claude used my connectors during a meeting. Where is that cost?*
It is reported as your own usage as a member and is not placed under `claude_meetings`.

*Why do some Claude Tag rows have no Slack channel?*
Claude Tag is Claude in Slack. First confirm that `slack_channel_id` is in `group_by[]`, since the field is populated only then. Even so, some Claude Tag usage has no channel recorded, and usage recorded before channel attribution was enabled is null. Usage outside Slack is always null.